**Q: I always assumed an AI governance policy meant hiring a pricey consulting firm. Can Claude really replace that for a nonprofit?**

For the drafting, you can do without expensive consultants. Claude can research regulatory requirements and considerations specific to nonprofits, while you supply what only an insider knows: your organization's mission and values. Those two inputs together are enough to produce a comprehensive AI governance policy, the document that sets rules for how staff use AI tools and who oversees that use. A lawyer is still part of the process, though. Compliance obligations vary significantly from place to place, so legal counsel should check that the policy meets your jurisdiction's requirements before it goes to the board for adoption.